Tomás, who writes software for a veterinary clinic, puts a heading above the visit notes in his prompt to Claude. More text follows the notes, and nothing marks the spot where the notes stop.

XML tags on Claude Platform mark both ends, because they come in pairs. An XML tag is a label in angle brackets. The opening tag, such as `<new_policy>`, goes before a part of the prompt. The closing tag, `</new_policy>`, goes after that part and carries a slash before the name. Tomás applies the same pattern to his notes:

```text
<visit_notes>
(text of the visit notes)
</visit_notes>
```

The name is the same in both tags, and the slash is what makes the second one the closing tag. Working together, the opening and closing tags show Claude where the visit notes begin and where they end.